Visitors to a cooking school's browser classroom sometimes can't get in, and others arrive without sound or picture. The site's developer follows the Zoom plugin's "SDK Logs & Troubleshooting" reference from Anthropic's knowledge-work-plugins repository. For Zoom Web SDK join failures, it enables verbose logging, logs the signature and meeting number, and passes `success` and `error` callbacks to `client.join`:

```javascript
ZoomMtg.setLogLevel('verbose');
console.log('Signature:', signature);
console.log('Meeting:', meetingNumber);
client.join({
  // ...params
  success: (res) => console.log('Join success:', res),
  error: (err) => console.error('Join error:', err)
});
```

Audio and video problems call for checking which devices are available and what state each permission is in:

```javascript
const devices = await navigator.mediaDevices.enumerateDevices();
console.log('Audio inputs:', devices.filter(d => d.kind === 'audioinput'));
console.log('Video inputs:', devices.filter(d => d.kind === 'videoinput'));

const micPermission = await navigator.permissions.query({ name: 'microphone' });
const camPermission = await navigator.permissions.query({ name: 'camera' });
console.log('Mic:', micPermission.state);
console.log('Cam:', camPermission.state);
```